**Permission dialogs in Claude Code 2.1.235**

Permission dialogs in Claude Code were improved in version 2.1.235. Their display text and their "don't ask again" options now always match what a grant would cover. In addition, when the contents cannot be fully displayed, the dialog withholds "don't ask again", so that choice is not offered for something the user can only partly see.